A nonprofit's communications manager has a fixed ad budget and a board that asks where every dollar went. Last week costs jumped without warning, and she suspects parts of her campaigns spend without bringing in sign-ups. Adspirer, listed as a plugin on the Claude marketplace, offers what its listing calls wasted-spend audits. These surface the keywords, ad sets, ASINs (Amazon product identifiers) and placements that spend money without converting, meaning without producing the action the ad is meant to drive. The audits also flag sudden shifts in cost or in conversion rate. For her, an audit would point to the items spending with no result and call out an abrupt cost change like the one she saw.